**My `sed` one-liner cut Claude's reply short the moment the answer contained a quotation mark. How do I fix the regex?**

Drop the regex and use `jq`, the command-line JSON tool. Strings in a Claude API JSON response can contain any character, so parsing with `grep` or `sed` breaks on quotes, on escapes and on multi-line content. Patching the pattern for quotation marks leaves the other cases broken. With the Messages API response saved in a shell variable named `response`, `jq` reads fields by their JSON path:

```bash
echo "$response" | jq -r 'first(.content[] | select(.type == "text")).text'
stop_reason=$(echo "$response" | jq -r '.stop_reason')
```

The first line prints the first text block, and the second stores the stop reason.